Grafana uses Claude to power an intelligent assistant for exploring observability data through natural language. Anthropic's guide "Building effective AI agents" says the assistant serves teams at all skill levels, from CTOs to junior engineers. A user can ask "What's the request latency for my checkout service?" and Claude automatically finds the relevant metrics and constructs appropriate queries in the PromQL and LogQL query languages.